**Zoom Apps SDK: how to detect a meeting starting or ending?**

Listen for `onMeeting`. According to the Zoom Apps SDK events reference in the partner-built Zoom plugin for Claude, this event reports meeting lifecycle changes, with start and end given as examples. The event object has an `action` field, and its values include `'started'` and `'ended'`. The reference leaves that list open, so those two are not presented as the only possible values.

```javascript
zoomSdk.addEventListener('onMeeting', (event) => {
  // event: { action: 'started' | 'ended' | ... }
});
```

`onMeeting` has to be listed in the `capabilities` array of `zoomSdk.config()`, and the listener is added after that call succeeds.